# Briefing for reviewers of anthropic-sdk-typescript pull requests

These checks come from `CLAUDE.md`, the guide for human and AI contributors to the anthropics/anthropic-sdk-typescript repository.

**Scope.** A PR should make one logical change, and a large feature arrives as stacked PRs. Unrelated changed files may mean the base is stale, which is why authors are told to rebase onto the current base before requesting review. The target is the default branch: `main` in the public repository, and elsewhere whatever `gh repo view --json defaultBranchRef` reports.

**Description.** Expect an account of what was wrong, what changed and how the author knows it works. Every new public name, parameter and option should be listed. The author should also call out behavior changes, wire-level changes, breaks in hand-written API, divergence from the other SDKs and anything they could not verify. A behavior change is ported to the other SDKs with links to the sibling PRs, or the author explains why it is specific to this language.

**Structure.** Compare new code with its neighbors, since a new sibling should follow their shape. Flag a copied helper where a shared one could be extended, and flag a helper with only one caller, which should be inlined. A newly extracted helper should already serve every existing caller in this same PR. A new cache needs a measured cost, with the number stated in the PR.

**Comments and docs.** The default is no comment at all. A needed one runs a line or two and gives a non-obvious why. Comments that restate the code, narrate its history, record tracked work or note what another SDK does break the rules. Public API carries a doc comment, and a behavior change updates it together with any Markdown guide covering the feature. `README.md` gains no documentation, and its only documentation link goes to the docs site.